**Why "MCP tool returned 403" counts as a poor message**

A message that merely relays a raw code is the poor example for a Claude Code plugin that uses MCP (Model Context Protocol) tools:

```
❌ "Error: MCP tool returned 403"
```

The better version states that the task could not be created and then gives three checks: that the user is logged into Asana, that they have access to the workspace 'Engineering', and that the project 'Q1 Goals' exists. Anthropic's plugin-dev toolkit draws this contrast under "Error Messages" in the mcp-integration skill's tool-usage guide.